# Briefing: scopes for exhibitors, speakers and hub hosts in Zoom Events

Exhibitors, speakers and hub hosts each have their own family of Zoom classic OAuth scopes, the named permissions that are tied to particular APIs. This briefing summarizes how the Zoom plugin for Claude, a partner-built plugin in Anthropic's knowledge-work-plugins repository, records them in its classic scopes reference.

**Exhibitors.** `zoom_events_exhibitors:read:admin` lets an app view an event's exhibitor information. Three APIs are attached to it: List exhibitors, Get an exhibitor and List sponsor tiers. Changes fall under `zoom_events_exhibitors:write` and `zoom_events_exhibitors:write:admin`, both described as "View and manage exhibitor information for an event". Their APIs create an exhibitor, update one for an event and delete one.

**Speakers.** Four scopes apply. The viewing pair, `zoom_events_speakers:read` and `zoom_events_speakers:read:admin`, offers List speakers and Get a speaker. The managing pair, `zoom_events_speakers:write` and `zoom_events_speakers:write:admin`, offers the create, update and delete operations.

**Hub hosts.** List hub Hosts is one of three APIs under `zoom_events_hubs:read` and `zoom_events_hubs:read:admin`, and the other two are List hubs and List hub videos. Adding or removing a host requires attention to spelling, since the write scopes use the singular "hub": `zoom_events_hub:write` and `zoom_events_hub:write:admin`.

Set side by side, the write scopes differ in one respect. Exhibitors and speakers each have a create, an update and a delete API, while the hub write scopes list only two operations, one that creates a new hub host and one that removes a hub host.